**Q: My understanding is that audit-website in the Beehiiv plugin for Claude repairs the problems it finds on my site as it goes. Have I got that right?**

A: No. The listing in the Claude plugin marketplace describes `audit-website` as a read-only audit, so it examines a beehiiv website and scores it without making edits. The audit looks for internal links that are broken or disabled and for SEO (search engine optimisation) fields that are missing. It also covers the site's navigation, redirect chains, image alt text and AI crawler visibility. What you get from it is a scored assessment across those areas, and any repairs are a separate step from the audit.